**What Word, PowerPoint and Outlook add to Office agents traces**

For PowerPoint (`slide`) and Outlook (`mail`), Office agents traces follow the common schema with nothing surface-specific added. Word (`doc`) differs: the lifecycle of a document edit can be followed as a funnel of events. They are `office_agent.doc_edit_received_total`, `office_agent.doc_edit_parsed_total`, `office_agent.doc_edit_applied_total` and `office_agent.doc_proposed_edit_reviewed_total`. An organization sees them after routing telemetry to its own OpenTelemetry collector, whether it uses Claude Enterprise or a direct provider (Bedrock, Vertex AI, gateway).